**`workflow_run.phase_started` (Claude Managed Agents, beta)**

`workflow_run.phase_started` signals that a workflow run's plan, the program written by a Claude Managed Agents session's agent, has entered a phase. Besides `id`, `processed_at` and `workflow_run_id`, the event carries `workflow_run_phase_id`. That value matches the `id` of one entry in the `phases` array on the run's `workflow_run.created` event, where the phase's `name` and `description` are found.